**An older MCP server returns prompts with no `resultType`. Should my client reject those as malformed?**

Don't reject them. The Model Context Protocol (MCP) 2026-07-28 specification has a backward-compatibility rule for this case: when a client receives a result from a server implementing an earlier protocol version, which does not include `resultType`, the client MUST treat the absent field as `"complete"`.

The field exists on `GetPromptResult`, the result of `prompts/get`, to indicate the type of the result so that the client can determine how to parse the object. The allowance for a missing value covers earlier-version servers only. A server that implements 2026-07-28 MUST include `resultType` in its results.